**Porting a thread event handler between Java, PHP, C# and Go**

Moving Claude Managed Agents (beta) event-handling code from one SDK language to another means renaming fields. The thread identifier ends in `Id` in Java (`sessionThreadId`), ends in `ID` in PHP (`sessionThreadID`), and begins with a capital in C# and Go (`SessionThreadID`). For the agent's name and the reason it stopped, Java and PHP use `agentName` and `stopReason`, while C# and Go use `AgentName` and `StopReason`. These correspond to the API fields `session_thread_id`, `agent_name` and `stop_reason`.